Owen, an analyst at an events company, wants to pull questionnaire results from the company's Zoom account into his weekly report instead of copying them by hand.

The Survey Management tag of the Zoom Accounts API serves this. The Accounts reference in the Zoom plugin for Claude, from Anthropic's `knowledge-work-plugins` repository, lists four operations for it, and all four use `GET`:

```
GET https://api.zoom.us/v2/surveys
GET https://api.zoom.us/v2/surveys/{surveyId}
GET https://api.zoom.us/v2/surveys/{surveyId}/answers
GET https://api.zoom.us/v2/surveys/{surveyId}/instances
```

In order, these get surveys (operation ID `getAccountSurveys`), get survey info (`getSurveyInfo`), get survey answers (`getSurveyAnswers`) and get survey instances (`getSurveyInstancesInfo`). The last three need a `{surveyId}` in the path. For his report, Owen calls the `/answers` endpoint for the survey he cares about, after checking its exact scopes on the Zoom API Hub operation page.